**Checklist after upgrading an agent's model?**

*The update to my Claude Managed Agents agent succeeded. What else references the old model that I need to chase down?*

Three things stay on the old agent version in Claude Managed Agents (beta), and so on the old model:

- **Version pins:** code that pins a version when it creates sessions. Pin the new version.
- **Scheduled deployments:** move each one to the new agent version.
- **Agents that list this agent:** update each so that its list references the new version.

The work cascades. Updating a listing agent gives that agent a new version as well, so its own pins, scheduled deployments and listing agents now point at an old version. Repeat the same pass for every agent that you update along the way.